**I've finished with one client for the morning and want to move to another engagement. What actually happens when I change matters in claude-for-legal's product-legal plugin?**

You run the `switch` subcommand with the matter's slug, which is its lowercase, hyphenated folder name:

```
/product-legal:matter-workspace switch zenith-renewal
```

The matter-workspace skill gives Claude three steps. First, it confirms that `matters/<slug>/matter.md` exists, and if the file is missing it offers `/product-legal:matter-workspace new <slug>` instead. Second, it edits the `Active matter:` line in the practice-level CLAUDE.md, the plugin's practice profile, so that it reads `Active matter: <slug>`. Third, it shows you the matter.md summary, so you can confirm that you are on the right matter.